The `"not_checked"` type (the NotChecked object) can appear in `purview_sensitivity_labels` on a `claude_file_text_extracted` activity from the Compliance API endpoint GET `/v1/compliance/activities`. It means the attempt to read Microsoft Purview sensitivity labels was either not made or not completed, for a reason unrelated to the file's content. A timeout is one such reason. The neighboring type `"unreadable"` covers the opposite case, where the file itself blocked the read.

```json
"purview_sensitivity_labels": {
  "type": "not_checked"
}
```